**Q: How many tools come with the Lifesight connector, and where do I find starter prompts?**

There are 22. The Lifesight connector for Claude, which links Claude to a workspace in the Lifesight marketing measurement platform, provides those 22 tools for two purposes: marketing measurement and budget planning. Names on the list include `get_mmm_report` (MMM stands for Marketing Mix Modeling) and `compare_budget_scenarios`. For starter prompts, look in the connector's setup guide, which contains example questions intended to help users get going. You put your own questions to Claude in natural language as well.